**Q: I was told to edit some settings file to hook my MCP server up to Claude for Desktop, but I can't find one on my machine. Is my install broken?**

A missing file is something you can fix yourself. Claude for Desktop is configured for Model Context Protocol (MCP) servers through a file named `claude_desktop_config.json`. You edit it in a text editor, and if it doesn't exist, you need to create it. On macOS, with VS Code installed, this command opens it at the expected location:

```bash
code ~/Library/Application\ Support/Claude/claude_desktop_config.json
```

Inside the file, list the servers you want to use under the `mcpServers` key. Save your changes and restart Claude for Desktop afterwards.